Six hours is the longest that a session can work on its own, with no user events, in Claude Managed Agents on Claude Platform on AWS. An agent left unattended on a long job won't continue beyond that mark until it receives an event with the user role, and any such event is enough. Sending it is how the session is reauthenticated. The requirement is called autonomous-session reauthentication, and it sets the AWS offering apart from first-party Claude Managed Agents.